**Claude Fable 5.2 and prompt lines that ask for less thinking**

Claude Fable 5.2 (`claude-fable-5-2`) treats anti-thinking instructions differently from its predecessor. Claude Fable 5.1 usually follows a prompt line such as "answer directly without deliberating." In Anthropic's testing, that kind of line didn't stop Claude Fable 5.2 from thinking at `medium` effort and above. Effort is the Claude API parameter that controls how deeply the model thinks. When you migrate a prompt from Claude Fable 5.1 to Claude Fable 5.2, delete these lines and lower the effort level.